# True or false: five statements about Claude web search

Decide on each statement before reading the verdict beneath it. All five concern the web search tool on Claude Platform, which lets Claude retrieve real-time web content.

**1. A Claude Managed Agents agent needs web search added to it before it can search.**
False. The agent toolset has web search on by default. The Messages API is where a developer must add a `web_search` entry to `tools`. The Managed Agents form lacks `max_uses`, `citations` and `cache_control`.

**2. Given the tool, `claude-opus-5-6` is expected to search before explaining recursion.**
False. Coding concepts, math, established facts and science fundamentals are stable knowledge, and Claude answers them directly. Creative writing and greetings are treated the same way.

**3. "Find last night's match score" is the kind of prompt that leads `claude-opus-5-6` to search.**
True. Scores, prices, rates, news and announcements are current information, and an explicit request to look something up is a trigger in itself.

**4. Any model that supports web search can use `web_search_20260318` with default settings.**
False. From `web_search_20260209` on, the default caller is code execution. Models without programmatic tool calling must set `allowed_callers: ["direct"]`, or the API answers with a 400 error that asks for it.

**5. `claude-mythos-preview` can search the web on Microsoft Foundry.**
True. Its other supported platforms are the Claude API and Claude Models on Google Cloud (Google managed). Web search is also supported on `claude-mythos-5`, `claude-mythos-5-1`, `claude-mythos-5-2`, `claude-fable-5`, `claude-fable-5-1` and `claude-fable-5-2`.